**For an incident timeline: how long can network activity and background jobs linger after pausing an agent on self-hosted Claude Managed Agents?**

These are the windows to account for:

- **Git transfers through the server:** they end within about 10 seconds.
- **Egress gateway traffic:** the gateway can send credentials for 1 minute and keep connections for 2 minutes.
- **Background processes:** they run until the session's container or pod ends. When a worker runs outside a container or pod, the processes can keep going even after the worker ends.

The remedy is the same in all three cases: stop the sandbox. That ends Git transfers and gateway traffic sooner, and it is the action to take for background processes.